Each client project at a web design agency gets its own GitHub repository, all inside one organization. The agency's script enumerates them nightly and rebuilds the list that Claude may use from Slack, and new projects wait a day.

A wildcard entry removes the need for that script. The repository lists of a Claude Tag Bundle, which give Claude access wherever the Bundle is attached in Slack, accept an `owner/*` entry. An entry such as `acme-labs/*` covers every repository that Claude's GitHub App reaches in the `acme-labs` organization. It also covers repositories that the App reaches later, so a new project is included without editing the Bundle.

The boundary is the App's installation: `acme-labs/*` doesn't cover a repository that the App can't reach. The agency can set the entry through the Claude Tag API, which is in beta for Claude Enterprise organizations only.